Jonas is benchmarking his Claude API app with and without a warm-up call. His second "cold" run came back suspiciously fast, because it sent the same text as the earlier run and shared that run's cache.

For speculative prompt caching, where a 1-token request warms the prompt cache while a user types, the Claude Cookbook recommends adding a timestamp to the cached context. It prevents unwanted cache sharing across sessions or runs. In Python:

```python
import datetime

block = {
    "type": "text",
    "text": f"""
Current time: {datetime.datetime.now().strftime("%Y-%m-%d %H:%M:%S")}
{large_context}""",
    "cache_control": {"type": "ephemeral"},
}
```

Within one session Jonas builds this block once and reuses it, since the warming request and the actual request need exactly the same context for a cache hit.